Being able to open a project in a Claude Enterprise organization says nothing about whether Anthropic's Business Associate Agreement (BAA) applies to it. What matters is the product that the project lives in. A project in any product other than chat is outside the agreement, however accessible it is. The BAA-eligible kind is Projects in chat, in an organization whose Primary Owner has activated HIPAA compliance and accepted the BAA.